**What is the Conquest MCP Server that shows up in the Claude marketplace?**

The Conquest MCP Server is a Claude marketplace listing that connects Conquest to Claude. Conquest's listing describes it as the company's "verifiable AI financial advice engine in Claude" and names three uses: creating plans, reviewing client goals, and applying SAM strategies. SAM is short for Strategic Advice Manager®, which is Conquest's AI expert system. The listing page carries an "Add to Claude" button and presents the server as a way to do this planning work "right where you work."